A contracts manager paused setup halfway for an urgent call and wonders whether she must start over.

The cold-start-interview skill of the commercial-legal plugin, in Anthropic's anthropics/claude-for-legal repository, tells Claude to read the team practice profile at `~/.claude/plugins/config/claude-for-legal/commercial-legal/CLAUDE.md` and act on its state. If the file does not exist, the interview starts. If it contains this comment, Claude is told to greet her and offer to resume from that section:

```
<!-- SETUP PAUSED AT: -->
```

If it has `[PLACEHOLDER]` or `[Your Company Name]` markers but no pause comment, the template was never completed, so the offer is to start fresh or resume where the placeholders begin. A populated file, with no placeholders and no pause comment, means skip unless `--redo` or `--side <sales|purchasing>` is passed.